**Q: How does Anthropic's legal plugin sort the NDAs that come in? Does it give a score?**

It uses three buckets instead of a score. The nda-review skill, part of the commercial-legal plugin in Anthropic's claude-for-legal GitHub repository, tells Claude to classify each inbound NDA (non-disclosure agreement) as GREEN, meaning route to signature; YELLOW, meaning it needs a lawyer's eyes on specific items; or RED, meaning stop and talk to legal first.

Those three definitions are stable. The criteria that decide which bucket an NDA lands in come from the team's own playbook of contract positions, stored in `~/.claude/plugins/config/claude-for-legal/commercial-legal/CLAUDE.md`. Claude classifies the NDA by applying the positions written in that file.